**Completing or trashing an Asana task**

Marking an Asana task complete is an ordinary update with a one-field body:

```
{"data":{"completed":true}}
```

Fields left out of the body are not replaced, since the update touches only what is sent. Anthropic's asana-api skill (claude-tag-plugins repository) lists the endpoint for this as `PUT /tasks/{task_gid}`. To send a task to the trash, the skill's reference points to the delete call on that path, `DELETE /tasks/{task_gid}`.